Which ID goes where? A sawmill's cut-list agent has a Python loop that receives jobs, and the developer has pasted the same identifier into two different arguments without being sure that is right.

It is not. In a Claude Managed Agents self-hosted environment, where your worker executes the agent's tools, a work item and its session have separate IDs. Each item yielded by `async for work in client.beta.environments.work.poller(...)` is awaited through `handle_item` with five arguments:

```python
await client.beta.environments.work.worker(workdir="/workspace").handle_item(
    work_id=work.id,
    environment_id=environment_id,
    session_id=work.data.id,
    environment_key=environment_key,
    work_secret=work.secret,
)
```

`work.id` identifies the work item, while the session ID sits one level down at `work.data.id`. `environment_id` and `environment_key` are read from `ANTHROPIC_ENVIRONMENT_ID` and `ANTHROPIC_ENVIRONMENT_KEY`. `work.secret` lets the worker mount the session's memory stores. Leave it out, and sessions with memory stores fail at claim time.